**Q: Someone asks for work my shop doesn't do. Does speed-to-lead still want a reply, even when I have nobody to recommend?**

A: Yes, in both cases. For a lead in its Out of scope bucket, the speed-to-lead skill in Anthropic's Small Business plugin calls for an honest reply saying the business doesn't do that work, plus a referral. In its example, the owner tells a prospect he isn't certified for commercial kitchen refrigeration and names another company and a contact there.

The skill reasons that in a small market the referral comes back, and that the alternative is a review complaining nobody answered. With no one to refer to, a short decline still goes out, since the skill holds that "Not something we do, sorry — didn't want to leave you hanging" beats silence.